**Three jobs, three web configurations in Claude Managed Agents**

The prebuilt toolset `agent_toolset_20260401` in Claude Managed Agents has two web tools. Each is switched with `enabled: true/false` in the toolset's `configs` list, like any other tool in the set, and the sites it can reach are narrowed with `allowed_domains` or `blocked_domains`.

**Job 1: reformat local CSV files.** No web access is needed, so both tools are listed and disabled. Relying on the environment's `networking` setting is not enough, because only the `limited` choice restricts `web_fetch` and `web_search`.

```json
"configs": [
  { "name": "web_fetch", "enabled": false },
  { "name": "web_search", "enabled": false }
]
```

**Job 2: summarize a vendor's status page at a known URL.** The agent has to read a URL, which is the work of `web_fetch`. It has nothing to look up, so `web_search` stays off.

```json
"configs": [
  { "name": "web_fetch", "enabled": true },
  { "name": "web_search", "enabled": false }
]
```

Since the site is known in advance, it belongs in the `allowed_domains` setting of the `web_fetch` entry. If the environment's networking is `limited`, the same site is also added to the environment's `allowed_hosts`.

**Job 3: survey articles on a new topic.** The agent has to find pages and then read them, so `web_search` and `web_fetch` are both set to `enabled: true`. The useful sites are not known beforehand, but a few unwanted ones are, and `blocked_domains` restricts those.